The site safety check in Claude Desktop on third-party (3P) compares website addresses with Anthropic's site safety list. Both ways that Claude works with web pages use it. Claude in Chrome, Anthropic's browser extension for Google Chrome and Microsoft Edge, checks website addresses against the list. The built-in browser checks public website addresses against the same list.